**I heard "The AI Investment Firm" only suggests Claude for summarizing morning news for PMs. Is that the whole list?**

No, the morning brief is one of five main use cases that Anthropic's guide "The AI Investment Firm" gives for portfolio managers and deal partners. The full set is:

1. Generating a morning brief, ranked by exposure.
2. Answering questions about positions and portfolio companies.
3. Running what-if scenarios in the analyst's model.
4. Checking diligence files for completeness.
5. Creating dashboards on demand.

So the guide has Claude working on scenario analysis, diligence review before committee and interactive dashboards as well as on news.